**Q: mcp-server-fhir lists RTF as supported, so I figure it has a proper RTF parser that keeps nested tables intact. Is that a safe assumption?**

No. RTF decoding in mcp-server-fhir, the experimental FHIR server in Anthropic's `healthcare` plugin, is minimal and is not a full parser. It is a group-aware strip with handling for cp1252, `\uN` and `\bin`, applied in-process when `get_document_content` reads an RTF or richtext attachment. The README describes this as fine for EHR (electronic health record) note bodies. Exotic RTF is where it falls short: nested tables and fields degrade to plain text.